**Q: My understanding is that Claude for Teachers' lesson-plan skill won't print a copyrighted story for me, and I have to supply copies. Right?**

That's right. In ELA lessons from the `k12-lesson-plan-creation` skill, the anchor text's Materials line says where the text comes from, so the teacher can put it in front of students. Public-domain text ships with the package. Copyrighted text is only cited by title, author, date and source; the teacher provides copies, and Claude is told to say so in chat as well. A URL goes in only after Claude confirms that it resolves; otherwise the citation stands alone. The skill's example reads: "Ain't I a Woman?" — Sojourner Truth, 1851 — public domain, ships on the student page; full text: https://www.nps.gov/articles/sojourner-truth.htm (confirmed).